`BetaManagedAgentsAutoPolicy` represents the `auto` permission policy of Claude Managed Agents (beta) in the Java SDK, from version 2.63.0 on. With this policy a tool call can pause for your approval. To make it the default for the agent toolset, pass it to `.permissionPolicy(...)` on `BetaManagedAgentsAgentToolsetDefaultConfigParams.builder()`, and pass that result to `.defaultConfig(...)` on the toolset builder.

```java
BetaManagedAgentsAgentToolset20260401Params.builder()
    .defaultConfig(BetaManagedAgentsAgentToolsetDefaultConfigParams.builder()
        .permissionPolicy(BetaManagedAgentsAutoPolicy.builder().build())
        .build())
    .build()
```